**`/workspace` files to copy after a restore**

The `/workspace` files of some sessions are lost once sandboxes start after a self-hosted Claude Managed Agents database restore. Two groups are affected: the sessions that you just archived while repeating your post-backup actions, and the sessions that are newer than the backup. Copy the `/workspace` files of both groups after the restore and before you start any sandbox.